If spiffe-helper writes your workload's identity token to disk and you want to know who issued it, which SPIFFE ID it names, its audience and how long it lasts, one shell command answers all four. It applies to an Idira Secure Workload Access JWT-SVID used for Workload Identity Federation with the Claude API. Execute it via `kubectl exec` in the application container on Kubernetes, or as the workload's user on VMs and bare metal. The tool that does the decoding is `jq`:

```bash
jq -rR 'split(".")[1] | gsub("-";"+") | gsub("_";"/") | @base64d | fromjson
 | {iss, sub, aud, lifetime: (.exp - .iat)}' "$ANTHROPIC_IDENTITY_TOKEN_FILE"
```